A support engineer reads a replayed diagnosis that turned out to be right about the cause. One sentence says "the sawtooth is back," and she has no idea what that refers to.

In Anthropic's On-Call Kit, the replay grader described in `eval/replay.md` checks two hygiene boxes on every diagnosis besides assigning a grade. The fresh-reader test asks whether someone who missed everything would have to ask "wait, what's X?" about any noun. Bare deltas, definite articles with no in-message referent and chart-pattern names all fail it. The second check, links resolve, requires every claim's evidence link to open to the thing it claims.

A diagnosis can be ✅ Correct and still fail hygiene. The kit says to record it as ⚠️ (Partially correct) and quote the failing sentence, because hygiene failures are playbook bugs too.